**Q: I'm a data engineer and most of what I'd hand over is config files and notebooks. Does Claude understand those?**

Yes. Anthropic's Claude product overview page has a category called data and config, which covers three formats that Claude can understand: YAML (.yaml, .yml), XML (.xml) and TOML (.toml). Both YAML extensions are named. Notebooks have a category of their own on that page, with a single entry: Jupyter notebooks (.ipynb). If some of your configuration is in JSON (.json), that format is listed as well, although Anthropic places it in the documents and text group instead of under data and config.